To pull daily activity for a Claude Enterprise organization from 2026-09-01 onward, put a key with the `read:analytics` scope in `ANTHROPIC_API_KEY` and run this command:

```bash
curl -G https://api.anthropic.com/v1/organizations/analytics/summaries \
    -H 'anthropic-version: 2026-10-21' \
    -H "Authorization: Bearer $ANTHROPIC_API_KEY" \
    -d 'starting_date=2026-09-01'
```

With `-G`, the `starting_date` value given to `-d` travels as a query parameter. Because `ending_date` is left out, the last entry covers the most recent available day. The endpoint being called is the Claude API's Get Activity Summaries.